Budgets, targeting and audiences for X Ads (Twitter Ads) can be managed in Claude, and reports can be pulled there too, with every change waiting for the user's approval. That is the claim made in the Claude marketplace listing for the plugin X Ads by Markifact, which credits these functions to Markifact's X Ads (Twitter Ads) MCP.